A process-improvement analyst at a retail chain wants to know whether her work management vendor develops AI features together with customers or only ships finished ones. In Asana's case, Anthropic's customer story says the company treats customer relationships as strategic partnerships, shaping products collaboratively in a way meant to achieve Asana's objectives and lay the foundation for mutual long-term success. That approach extended to Asana's AI implementation, which uses Claude. At the time of the story, Asana was running beta programs to explore three areas: custom workflows, proactive insights and process improvements.